A biotech company's internal chargeback tool shows a sizable line whose project is `null`. The analysts insist that they ran all their Research tasks inside claude.ai projects, so the developer suspects a bug.

Such a row can be normal. Usage and Cost Analytics API reports by project and project tag (beta, for Claude Enterprise organizations with access to project tags) use `null` for usage that has no project or no tag value, and they place certain costs under no project. Two examples:

- A portion of the cost of every claude.ai Research run.
- Most usage that predates the point when reporting by project became available to the organization.

The first example fits the analysts' case: part of each Research run lands outside any project. The tool should keep the `null` row, because a report's rows from all pages add up to the range's total, and finance should decide who pays that amount before charging departments.